Reviewing a commercial real estate lease can involve its amendments as well as the original PDF, and one component in a Claude marketplace plugin is described as covering both. Using CREparser, it abstracts and reviews these documents into key terms, rent schedules, critical dates and risk flags. Each term, according to the description, carries a citation to its highlighted clause. This component is called lease-abstraction, and it is included in the CREparser Lease Abstraction plugin.